`created_at_gte` and `created_at_lte` are optional String arguments of the `anthropic_beta_bedrock_memory_stores` data source in the public beta Anthropic Terraform provider. With `created_at_gte`, only memory stores created at or after the given time are returned, and that bound is inclusive. With `created_at_lte`, only memory stores created at or before the given time are returned.

```hcl
data "anthropic_beta_bedrock_memory_stores" "example" {
  created_at_gte = var.earliest
  created_at_lte = var.latest
}
```